After your code runs a custom tool for a Claude Managed Agents session (beta), the output has to go back and be matched to the call that asked for it. The match is made by ID: copy `id` from the `agent.custom_tool_use` event into `custom_tool_use_id`. Wrap the output in a text block, and give the event the type `user.custom_tool_result`. In TypeScript:

```typescript
await client.beta.sessions.events.send(session.id, {
  events: [{
    type: "user.custom_tool_result",
    custom_tool_use_id: event.id,
    content: [{ type: "text", text: result }],
  }],
});
```